Apps "where the economics actually work for sharing" is how Anthropic characterized a capability it announced on July 25, 2025. The mechanism behind the phrase is that an artifact Claude creates can itself call Claude through an API, so the artifact becomes an AI-powered app. These API-connected creations, built and hosted in the Claude app, are Claude-powered artifacts.